A language-tutoring app attaches a custom `X-Lesson-Tag` header to its Claude API client, but one kind of call should go out without it. The developer has written a small helper that searches the configured headers for the exact capitalization first, fearing that a removal spelled `x-lesson-tag` would miss.

On the `anthropic` Python SDK 1.x that lookup is unnecessary. The SDK's `omit` value, which removes a header, matches the name case-insensitively. Applying `omit` to `x-lesson-tag`, `X-LESSON-TAG` or `X-Lesson-Tag` drops the same header, whichever spelling added it.

The reason is that 1.x treats header names case-insensitively throughout its merge of `default_headers`, `extra_headers`, `with_options(default_headers=...)` and `ANTHROPIC_CUSTOM_HEADERS`. Removal uses the same matching as replacement, so the capitalization helper can be deleted.